Certifying compliance can go wrong in three named ways: the certification is overbroad, a residual obligation remains unresolved, or it is inconsistent with a prior position. A non-lawyer facing that risk can ask an attorney whether the gap is truly closed, whether risk-accepting it (documenting a decision not to fix it) with a rationale would be better, and whether outside counsel needs to concur. Both lists come from the attorney brief in gap-surfacer, the policy-gap tracking skill in the regulatory-legal plugin of Anthropic's claude-for-legal GitHub repository.